Shipping a release to the App Store or Google Play is one of several jobs that an AI assistant can carry out on Bitrise, a mobile CI/CD platform. The others are registering and configuring apps, triggering and monitoring builds, managing artifacts and caches, and orchestrating pipelines. All of these capabilities appear in the Claude marketplace listing for the Bitrise MCP Server.